**Q: New to the Claude API. What kinds of questions is the web search tool actually good for?**

Claude's built-in web search tool (type `web_search_20250305`) works best in four situations: current events and recent developments, specialized information that isn't in Claude's training data, fact-checking and finding authoritative sources, and research tasks that require up-to-date information. A question about the latest developments in quantum computing is a typical example of the first kind. You don't choose per question: include the tool's schema in the `tools` array, and Claude decides when a search would help. Your organization has to enable the Web Search tool beforehand in the settings console at https://platform.claude.com/settings/capabilities.